# Why the 1M context window entry is missing from the picker

When the model picker in Claude Desktop on third-party (3P) shows no 1M context window entry, suspect a mismatch of names. If the LLM gateway's discovery reports full model IDs while your entry's `name` is only an alias like `sonnet`, the two don't match and the setting has no effect. Copy the exact ID from the gateway's `/v1/models` response into `name`, and set `supports1m` on that entry.